Part 0 of the cold-start-interview skill, in the employment-legal plugin of Anthropic's claude-for-legal repository, carries the title "Who's using this, and what's connected". It consists of three quick questions that Claude asks ahead of any employment specifics. The skill describes their role in one line: "These shape how the plugin works, not what it can do." The questions cover who will use the plugin day to day, the user's practice setting, and which connectors are available.